The account ID check is one of the protections for a connector's permission screen in sign-up with Claude (beta). Your authorization server writes the ID of the account displayed on the screen into the form behind the allow button. On submission, the server compares that ID with the account logged in to this browser's session and proceeds only if they're equal. If they differ, it has two options: show the login page, or show the permission screen again, this time for the logged-in account.